**The memory handler**

The memory handler is the client-side code that carries out each command of the Claude API memory tool (`memory_20250818`), which stores Claude's files between conversations. Writing it is the second of two setup steps, after adding the tool to the request's `tools` list. It has to cover every memory command, and it must reject any path outside `/memories`. That check is the protection against path traversal, where a requested path points beyond the memory directory.